Protecting one file from modification inside an otherwise writable directory takes a single entry in Anthropic Sandbox Runtime (srt):

```json
{
  "filesystem": {
    "denyWrite": [".env"]
  }
}
```

Writes to `.env` stay blocked even if the current directory is allowed, because for writes the deny wins. The setting it overrides is `filesystem.allowWrite`, the list of writable paths, which grants no write access when empty. Reads in srt resolve conflicts the other way round: there the allow list takes precedence.